**Q: Our admin says the Google Cloud project is all set up for Claude. Is my account good to go, or is there a permission I still need?**

A prepared project doesn't give your account access on its own. On Claude on Google Cloud (Google managed), whichever identity makes the calls needs an Identity and Access Management (IAM) role containing the `aiplatform.endpoints.predict` permission. Agent Platform User, with the ID `roles/aiplatform.user`, is one role that includes it. Every person who will use Claude needs this for their own account, in addition to signing in with Application Default Credentials, which Claude Code uses for its calls.